**Worked example: a nightly maintenance run with a Claude Code Setup hook**

A team wants a scheduled job that clears a build cache and then asks Claude for a short report. They use `Setup`, the Claude Code hook event triggered by launch flags.

The matcher for `Setup` mirrors the flag: `maintenance` matches `claude -p --maintenance`, while `init` matches `claude --init-only` or `claude -p --init`. The team's command hook also reads its JSON input from stdin and inspects the `trigger` field, which `Setup` hooks receive on top of the common input fields and which holds either `"init"` or `"maintenance"`:

```bash
#!/bin/bash

TRIGGER=$(jq -r '.trigger')

if [ "$TRIGGER" = "maintenance" ]; then
  rm -rf ./build-cache
  if [ -n "$CLAUDE_ENV_FILE" ]; then
    echo 'export DEBUG_LOG=true' >> "$CLAUDE_ENV_FILE"
  fi
fi

exit 0
```

`CLAUDE_ENV_FILE` names a file for persisting environment variables, and `Setup` hooks can use it just as `SessionStart` hooks do (a hook running in PowerShell can't). After this hook runs, the session's subsequent Bash commands see `DEBUG_LOG=true`.

The scheduler launches the job like this:

```bash
echo "List the failing tests" | claude -p --maintenance --output-format stream-json --verbose
```

The piped text is there because `-p` needs a prompt, either as an argument or on stdin, to start or continue a conversation. The team could leave it out if a `SessionStart` hook returned `initialUserMessage`, or when resuming a session with a deferred tool call.

The last two flags make the hook visible. With `-p`, the only place where a `Setup` hook's stdout, stderr and exit code appear in the output is in `hook_response` events, which require `--output-format stream-json --verbose`.